A home-server backup assistant returns only the normal output of each command, so Claude receives an empty string when an archive job prints an error. The Python handler also has no way to reset a broken shell.

Both gaps close once the handler follows the input shapes of the Claude API's bash tool (`bash_20250124`). The `tool_use.input` holds either `{"command": "<string>"}` or `{"restart": true}`. Check `restart` first: reset the session and return a confirmation string. Otherwise run `command` and return stdout and stderr combined.

```python
def handle_bash(tool_input, session):
    if tool_input.get("restart"):
        session.reset()
        return "Shell session restarted."
    stdout, stderr = session.run(tool_input["command"])
    return stdout + stderr
```

Here `session` is the application's own shell wrapper. Because `command` is untrusted model output, the wrapper should execute it in an isolated environment: a container, a VM or a restricted user.